ChartMogul is listed in the Claude marketplace as a plugin, with the short description "Analyze subscribers, recurring revenue, and churn." The plugin is backed by ChartMogul's MCP server. According to the listing, that server gives AI assistants secure access to a company's subscription analytics and its customer data, so an assistant can work with those records when a user asks about the business.